A team building a trip-rebooking assistant tunes it on the same test conversations they use to report its accuracy, and the reported figure keeps looking better than what travelers experience. They need a way to score changes on cases the tuning never saw.

Anthropic's searches with the Claude API skill's `hillclimb` command, which automatically tries effort, model and prompt changes, offer a pattern to copy. On tau2-bench retail, a conversational-agent benchmark, the 114 tasks were divided in half: 57 for the search to work with, and 57 held-out tasks that it never read. Repetition depended on the stakes. Each starting point and the confirmed final configuration were scored as the mean of three held-out runs, kept steps were judged on two runs, and other candidates got one or two. The travel team can split its own conversations the same way and report held-out numbers.